**Q: Planning a hierarchy on Amazon Bedrock: a top coordinator whose workers are coordinators themselves. What may go in the roster?**

That nesting isn't allowed. For Claude Managed Agents on Amazon Bedrock, agents referenced in a coordinator's `agents` roster must not have `multiagent` set themselves (depth limit 1). They must also exist and must not be archived.

In the beta Create Agent endpoint, the roster takes 1 to 20 entries in three forms: an agent ID string (the most recent version), a versioned `{"type":"agent","id","version"}` reference, or `{"type":"self"}` for recursive self-invocation, which may appear at most once.

```json
"multiagent": {
  "type": "coordinator",
  "agents": ["<agent ID>", {"type": "self"}]
}
```

Entries must reference distinct agents after `self` and string forms are resolved, and no two may name agents with the same name, in any letter case.